**Q: If I'm supposed to read history before the live events when resuming a Claude Managed Agents session, I should call `list` first and open the stream afterwards, yes?**

Opening and reading are separate steps. Open the stream first, so that it is buffering server-side. Then read the history. Consume the stream last. In TypeScript:

```ts
const stream = await client.beta.sessions.events.stream(session.id)

for await (const event of client.beta.sessions.events.list(session.id)) {
  // history
}

for await (const event of stream) {
  // live events
}
```

"History before live" refers to the two loops: the `events.list()` loop finishes before you start tailing `stream`, although `stream` was opened earlier. The two can overlap, so record event IDs during the history loop and dedupe on them in the live loop.